**Back from holiday to a flood**

Ravi's laptop assistant reacts to repository pushes. After a week switched off, he does not want it to work through seven days of old activity, only the last few minutes.

The `maxAgeMs` parameter of the Model Context Protocol (MCP) Events extension (SEP-3415, created 2026-10-05, status Final) bounds the backlog. It is an optional integer in milliseconds, accepted by poll, push and webhook alongside `cursor`, the opaque saved position. The server begins replay from whichever is later: the supplied cursor or `now − maxAgeMs`.

```json
"cursor": "<persisted cursor>",
"maxAgeMs": 300000
```

With these values Ravi gets at most the last five minutes. Two cases ignore `maxAgeMs`. One is a `null` cursor, which already means "now", so the parameter cannot fetch history from before the subscription started. The other is an event type that does not support replay.